The CircleCI case study, titled "How CircleCI built a code validation agent with Claude," reports a result for one large enterprise customer of CircleCI: analysis time dropped from 14 hours to 18 minutes. A team that had previously waited until the following morning to learn whether a change was safe got that answer in minutes.